**Identifier schemes that SEP-3392 rejected**

SEP-3392 (Extension Lifecycle, created 2026-09-25) turned down two identifier designs for Model Context Protocol (MCP) extensions. One gave Experimental and Beta extensions a distinct identifier, such as `io.modelcontextprotocol.experimental/<name>`. Every stage change would then force new code and identifiers, so the SEP uses a `revision` string in the extension's settings object instead. The other was SEP-2133's new identifier for every Stable breaking change, which leaves old and new behavior coexisting indefinitely. Behavior is keyed to the negotiated protocol revision instead, and a new identifier appears only when both behaviors must coexist under one revision.